The Three-Dimensional Map is part of the science teacher plan in Anthropic's `k12-lesson-differentiation` skill. It has five entries. The Science and Engineering Practices (SEPs) and Crosscutting Concepts (CCCs) each appear by name with a gist of at most 10 words, and the Disciplinary Core Idea (DCI) is stated briefly. A conceptual prerequisite grounds the Below-tier scaffolds, and a Forward PE (the next Performance Expectation) grounds the Above-tier extension; these two are written as code plus a gist of at most 10 words. Under the density rule, the lesson's PE is quoted verbatim exactly once, in the plan's header.